A 400 on the first request to a newly routed Claude model deserves a close read before anyone touches the history. If the error text names a request field, the target model may be refusing a setting that the previous model took, which is a validation error and not a binding failure of preserved thinking. Leave `messages` as they are and adjust the request to settings and message shapes that every model in the route accepts. The setting to check in this case is the `thinking` configuration.